**The email list in Claude for Financial Advisors**

Claude for Financial Advisors is an Anthropic plugin that gives financial advisors ready-to-run workflows for Claude Cowork. It consists of skills written as plain instructions in Markdown and JSON, and it holds no client data. When an advisor runs a skill, Claude pulls what it needs from third-party systems through connectors, which link Claude to the tools the firm already uses. Anthropic describes the project as a reference implementation that is not actively maintained or monitored.

Email is one of the categories of tool the plugin covers. The file `partials/connectors/email-examples.md` names two email systems, and the plugin ships a connector for each of them:

- Gmail
- Microsoft 365

A firm's email can be either one. The file states that the list "gives examples, not a preference," so Gmail's place at the top does not rank it above Microsoft 365.

The file also separates two questions that are easy to confuse. The first is which email systems exist, and the list answers it. The second is which of them is connected in the current session, and the list never answers that. According to the file, whether a system is connected "is settled only by looking for its tools." It follows that Claude is told never to report a system as connected, or as not connected, because its name appears on the list. The rule runs in both directions: an entry is not evidence that Gmail or Microsoft 365 is connected, and it is not evidence of a missing connection either.